**Did the price per token change between the two Sonnet versions?**

A team running a language-tutoring chatbot on Claude Sonnet 5 is considering Claude Sonnet 5.5. Looking at Anthropic's cost and intelligence benchmarks for Claude Platform, one developer wonders whether any gap between the models just reflects different rates for text sent and text generated.

For the Claude Sonnet 5.5 runs of September 24, 2026, those two rates match. The cost figures use $2 USD per million input tokens and $10 USD per million output tokens, the same prices used for Claude Sonnet 5. Tokens are the units in which input and output are billed.

Input and output prices therefore do not explain a cost difference between those results. The team should still test the upgrade on its own tutoring conversations and compare cost per completed task, because a newer model can raise or lower that cost.